**Q: A while back I saved an API key in my Windows settings, and now I'd like Claude Code to go back to my subscription. What's the permanent fix?**

Delete the `ANTHROPIC_API_KEY` variable from the System Environment Variables settings in Windows. The Environment Variables dialog is reached through System Properties → Advanced → Environment Variables. Restart your terminal afterward, since failing to restart after changing environment variables is a common mistake. As long as the key remains in your environment, Claude Code prioritizes it over your subscription and charges the key's API account at pay-as-you-go rates. To verify the change, run `/status` in Claude Code, or check the variable in PowerShell outside Claude Code:

```powershell
echo $env:ANTHROPIC_API_KEY
```